The mid-conversation system message pattern in the Anthropic Python SDK has two parts. The top-level `system` holds `STABLE_SYSTEM`, an unchanging prompt marked for caching with `cache_control`. The `messages` list adds the new user turn to `history` and then the fresh instruction under role `system`. `MODEL_ID` must name a Claude API model that supports the feature, since others return a 400.

```python
response = client.messages.create(
    model=MODEL_ID,
    max_tokens=16000,
    system=[{"type": "text", "text": STABLE_SYSTEM, "cache_control": {"type": "ephemeral"}}],
    messages=history + [
        {"role": "user", "content": user_message},
        {"role": "system", "content": "Terse mode enabled - keep responses under 40 words."},
    ],
)
```